**Plugin script execution pattern**

Plugin script execution is a pattern for Claude Code plugin commands, described in the command-development skill of the plugin-dev plugin. It runs a Node.js script that the plugin provides. The line uses the bash-execution syntax, an exclamation mark followed by a shell command in backticks:

```markdown
!`node ${CLAUDE_PLUGIN_ROOT}/scripts/script-name.js $1`
```

`${CLAUDE_PLUGIN_ROOT}` is the environment variable that gives a portable path to the plugin's files, and `$1` is the command's first positional argument, which is passed on to the script.